A design manager noticed that his team kept polishing existing screens while leadership was asking for a product rebuilt around AI agents. He had assumed the engineering would be the slow part. monday.com's team reported the opposite about its own agent-first rebuild: the mental model was harder to change than the technology. Their explanation, given in Anthropic's August 20, 2026 article, is that people naturally want to protect quality and go on improving what already works. Shifting teams from asking "how do we responsibly improve the current product?" to asking "how do we responsibly rebuild it for a different future?" took monday.com longer than the technical work did. The manager put both questions in front of his designers and asked which one their current tasks answered.